**Get RBAC Role with curl**

Get RBAC Role, a beta Claude API endpoint for Claude Enterprise organizations only, retrieves an RBAC (role-based access control) Role by ID. With curl, the request is:

```bash
curl https://api.anthropic.com/v1/organizations/rbac_roles/$RBAC_ROLE_ID \
    -H 'anthropic-version: 2026-10-21' \
    -H "Authorization: Bearer $ANTHROPIC_API_KEY"
```

The shell variable `$RBAC_ROLE_ID` supplies the role's ID in the path. The second header carries the API key from `$ANTHROPIC_API_KEY` as a Bearer token in `Authorization`.